**Old-style `.xls` workbook, a WebP image, and a `.py` script: will Claude's code execution environment read these, or is it CSV only?**

All three work. The Python environment in Claude's code execution tool can process various file types uploaded through the Files API, including:

- CSV
- Excel, both `.xlsx` and `.xls`
- JSON
- XML
- Images in JPEG, PNG, GIF, or WebP format
- Text files such as `.txt`, `.md`, `.py`, and others

The route in is the same for each type. Upload the file with the Files API, reference it in your message with a `container_upload` content block holding its file ID, and include the code execution tool in the Messages API request. Processing relies on pre-installed libraries, since the container has no internet access.